A site reliability engineer has replaced her company's older copy of Anthropic's Linear integration with the newer one. She wants to know whether any setting kept outside the code has to change too.

One does. In the anthropics/claude-quickstarts version of the Linear × Claude Managed Agents example, a bridge between Linear and Anthropic's hosted agent runtime, the Anthropic webhook route is different. A webhook route is the path on her server to which events are delivered.

```
old (claude-cookbooks):    /cma-webhook
new (claude-quickstarts):  /managed-agents/webhook
```

The endpoint URL is stored in the Claude Console, so anyone who set up the old claude-cookbooks version has to edit it there. She opens Claude Console → Manage → Webhooks and updates the endpoint URL so that it points to `/managed-agents/webhook` instead of `/cma-webhook`.